# Handoff note: taking over plugin releases

You are inheriting the job that publishes our Claude Enterprise plugins from CI through the Plugins API. It uploads every tagged build and decides when members get each one. The next plugin you onboard will be brand new, so here is that path.

**Prerequisites.** The job's Enterprise Admin API key has `read:plugins` and `write:plugins`. The plugin has to be organization-owned and live in a `manual` marketplace, because a marketplace synchronized from Git refuses uploads.

**The four setup steps, done once per plugin:**

1. Locate the marketplace.
   ```
   GET /v1/organizations/plugin_marketplaces?owner_type=organization&source=manual
   ```
2. Create the plugin from build one with `POST /v1/organizations/plugins`. Include the marketplace's ID as `marketplace_id`, or omit that field for the library marketplace. This build becomes the served version, the one members get. Save `latest_version_id` from the response, since that is its ID.
3. Look at that version's `content_scan`. Continue on `null` (not scanned) or on `completed` with `pass` or `warn`. Resolve anything else first.
4. Pin the plugin by naming the version to serve, although it is already served:
   ```
   POST /v1/organizations/plugins/{plugin_id}

   {"served_version_id": "<the first version's ID>"}
   ```

**Think before step 4.** There is no unpin. From then on, each upload is stored but not served, and every build meant for members needs an explicit promotion.

**If the plugin already exists** in a `manual` marketplace, skip steps 1 and 2 whether or not it is pinned. Pick the version you want served, note its ID, and enter at step 3. Step 4 then sets the pin through the API, however an earlier pin was set.